`claude_meetings`, a `product` value in the legacy Claude Enterprise cost report `GET /v1/organizations/analytics/cost_report` (scope `read:analytics`), covers work that Claude Meetings runs for the organization rather than for a user account. It does not capture all of that work: some is reported under `claude_code`, including work from before the organization's reports began to show `claude_meetings`. Other Claude Meetings usage, such as Claude using a member's connectors in a meeting, is reported as the member's own usage and not under this value.